Priyanka sells loose-leaf tea online. Her news doesn't go only to social networks: she also keeps a blog on her store, a business listing on Google and a chat community for regular customers. She wonders whether a scheduling tool stops at social media or reaches those places too.

The Hermoso Social Scheduler plugin, listed in the Claude marketplace, goes beyond social networks. Its listing adds Google Business Profile, WordPress, Webflow, Wix, a Shopify blog, Slack, Discord and Whop as destinations, with the condition "where connected." So Priyanka's spring harvest announcement can be published or scheduled to her Shopify blog, her Google Business Profile and her Discord community, provided each of those accounts is connected. The plugin handles her own posts on her own accounts.